Someone who wants to search for hotels, check availability and make reservations with help from Claude can add a plugin built for that purpose. The approach it takes is to locate a hotel first and then book directly with that property. This plugin is DirectBooker, and its entry in the Claude marketplace, which carries an "Add to Claude" link, is found at claude.com/marketplace/plugins/directbooker.